**How breakdown-to-next-report handles weak evidence**

The breakdown-to-next-report skill in the Claude for Manufacturing plugin gives Claude a specific instruction for three cases of weak evidence. For a new machine with no history, Claude falls back to the manual and to sibling assets of the same model. When close-out notes, the technician's free-text account of what was found, are terse or useless, Claude reports the coverage honestly rather than over-reading "fixed." When photos are ambiguous, Claude describes what is visible and does not assert a diagnosis from an unclear image.